Current Claude Fable, Mythos, Opus and Sonnet models, along with Claude Haiku 5.5, share one pair of token limits on the Claude API. The context window is 1M tokens, and the max output, the most tokens a response can contain, is 128K. Claude Haiku 4.5 is the only current model outside this group, at 200K and 64K, and the Mythos models are limited to verified organizations. The Models API reports the live values as `max_input_tokens` and `max_tokens`, shown here in the Python SDK for Claude Opus 4.8.

```python
m = client.models.retrieve("claude-opus-4-8")
m.max_input_tokens   # 1000000
m.max_tokens         # 128000
```